Rate limit values written into a proxy's configuration stop matching reality once Anthropic changes the limits for that organization. The fix is to have the proxy or gateway fetch the configured limits itself, once at startup and then periodically. The endpoints that supply those current values make up the Rate Limits API in the Claude Admin API.